Authentication status, credit usage and local setup each lend their name to a tool: `caffeine_auth_status`, `caffeine_credit_usage` and `caffeine_local_setup`. These three sit apart from the larger groups of project tools, such as `caffeine_create_project`, and chat tools, such as `caffeine_chat_send`. Claude gets them, together with those groups, from the Caffeine connector, the Claude marketplace entry for the Caffeine AI app builder.